**So if the perfect item for one part of my plan is sold out, the commerce-agents shopping agent still goes ahead with the rest of the plan, correct?**

Correct. The `planning-goals` skill in Anthropic's anthropics/commerce-agents repository tells Claude to "Plan nothing around an out-of-stock item." The affected step is handled in one of two ways. Claude either gives it the in-stock option or notes that the item is unavailable. The other steps go ahead in the meantime, so a single sold-out product does not hold up the remainder of an event, trip or project plan.